**Worked example: a performance termination with severance**

Suppose an employer plans to terminate one employee, aged 52, for performance. The manager says the work has been weak for a year, but the file holds a recent positive review and no written warning. Counsel runs the termination-review skill from the employment-legal plugin in Anthropic's claude-for-legal repository.

*Severance (Step 4).* The skill sends Claude to the standard severance practice in the plugin config and asks whether severance is offered and whether it is by formula or discretionary. Here it is offered by formula. A release is usually required in that case, because the payment is the consideration for it.

*Age.* The employee is 40 or over, so the federal OWBPA requirements described in the skill come into play: a consideration period, a revocation period and required advisements. Decisional-unit disclosures belong to group terminations, and this is a single one. The day count has to be researched and not recalled.

*Documentation (Step 5).* This check matters especially for performance cases. It asks whether there is a paper trail of written warnings, a performance improvement plan (PIP) or feedback documents, and whether that trail is consistent. The positive review is a writing that contradicts the stated reason, as a recent bonus or promotion would be. The "why now" question is also open: after a year of underperformance, what changed? That answer should be documented.

*Citations.* Each authority in the plan is tagged by origin. A rule retrieved through a connector shows `[Westlaw]`, `[CourtListener]` or the MCP tool name, and one that counsel supplied shows `[user provided]`. Anything marked `[web search — verify]` or `[model knowledge — verify]` has higher fabrication risk and is checked first. The skill forbids stripping or collapsing these tags.